**I assumed the Tunnels API in the Claude API was stable by now, so I dropped the beta header from my certificate requests. Was that a mistake?**

Yes, put it back. The Tunnels API is in research preview, and its requests must carry this header:

```
anthropic-beta: mcp-tunnels-2026-06-22
```

That applies to Create Tunnel Certificate (`POST /v1/tunnels/{tunnel_id}/certificates`) along with the rest of the Tunnels API. Research preview also affects how much stability you can count on: the API may change without a deprecation period, so a phase-out window ahead of a change is not promised. Take that into account before you build automation around it.